A travel booking company has a script that points Slack channels at the places where Claude's sessions should run. Some writes fail with `404` and others with `400`, and the script logs both as "bad environment".

The two codes mean different things when writing `environment_id` through the Claude Tag API (beta, Claude Enterprise organizations only). This setting takes the ID of an active environment (`env_`) or a self-hosted runner pool (`ccpool_`).

* `404`: the organization doesn't have that environment or pool.
* `400`: an archived environment returns this code.

On a `404`, the script should report that the ID isn't one of the organization's own, perhaps from a typo. On a `400`, the developer should check whether the environment is archived and choose an active one. A restricted pool is subject to separate rules.